To keep configuration simple, the developer of a meeting-notes product wants all customers to share one Claude Platform workspace. That workspace has extra safeguards switched on for the larger accounts, and she expects the smaller, unmarked accounts to pass through unaffected.

They wouldn't. When a workspace has Enterprise Frontier Safeguards (EFS) on, EFS applies to every request sent there, and the platform's bucket holds the resulting safety data. A platform must therefore never send requests for a customer without EFS through a workspace with EFS on.

Her router needs a second destination, the workspace without EFS. Customers who aren't eligible, or who get neither EFS nor zero data retention from the product, go there, with the ID of their unmarked user profile on each request. For a customer already on EFS, a separate procedure covers moving their traffic off EFS.